The vendor-check skill in Anthropic's Legal Productivity Plugin specifies what to look for in two systems, when they are connected. In the CLM (Contract Lifecycle Management) system it seeks active agreements, agreements expired in the last 3 years, agreements in negotiation or pending signature, and amendments and addenda. In the CRM (customer relationship management) system it seeks account status and relationship type, associated opportunities or deals, and contact information for the vendor's legal or contracts team.